Tomasz manages a fleet of rental bicycles. His dashboard reports breakdowns after they happen, and its alerts go to a shared inbox that nobody owns. He wants to know what to watch, how much notice it would give, and who should hear about it.

Those three questions match part of the review given by What If the Lookout Built This, a Claude marketplace plugin by Lex from SigmaStudioz. Its listing says the review includes "the leading indicator with its lead time and a trigger that reaches a named person." The leading indicator is the early-warning signal that appears before the damage lands. Its lead time is how far ahead it appears. The trigger goes to a named person, which addresses Tomasz's unowned inbox. He gets this review by adding the plugin to Claude, describing his setup, and asking to have the Lookout take a look.